Five minutes is the lifetime of a Zoom OAuth authorization code. Once it has passed, the code is expired and the app has to restart the flow; Zoom reports this case as error 4733. A code that is invalid is handled by generating a new one, and that case is error 4734. Both codes and their fixes are documented in the zoom-oauth skill of the Zoom plugin for Claude, in the anthropics/knowledge-work-plugins repository.